**My placeholder isn't replaced when it's part of the URL. Bug?**

*In Claude Managed Agents I vaulted a secret as an environment variable, and the agent builds it into the endpoint's path with `curl`. The host is allowed, yet the call fails.*

This is the designed behavior. For `environment_variable` vault credentials, the sandbox holds an opaque placeholder, and the real value is substituted into request headers and the request body only. A secret embedded in the URL path is never substituted, so endpoints that authenticate by a secret path can't be vaulted at all. Slack incoming-webhook URLs are a typical case.

Switch to header-based auth for the service. With Slack, that means calling `chat.postMessage` with a bot token in the `Authorization` header.